# Troubleshooting: code written for 0.1.0 of the Anthropic SDK for Rust breaks on 0.2.0

Version 0.1.0, the first public beta of the Anthropic SDK for Rust, and version 0.2.0 both carry the date 2026-12-16, but 0.2.0 included breaking changes.

**Symptom: `AlreadyMemberErrorDetails` no longer exists.** Version 0.2.0 dropped the `ErrorDetails` variants for error codes that come without data, together with their types. For those codes `details()` returns `ErrorDetails::Unknown`. Match on `error_code()`, which still yields a variant such as `ErrorCode::AlreadyMember`.

**Symptom: `last_error` is missing from `delivery_health`.** The beta telemetry destinations resource was aligned with the generally available API in 0.2.0, the release that also added telemetry destinations outside beta. Read `last_error`, `last_error_at` and `last_success_at` under `delivery_health.traces`. The beta resource also stopped sending a beta value by default.

**Symptom: a deleted telemetry destination has no `id`.** `BetaDeletedTelemetryDestination` carries `telemetry_destination_id` in its place.

**Symptom: a negative number passes through a structured output.** As a performance improvement, 0.2.0 began parsing a structured output once when its type has no limits. A field like this one is affected:

```rust
#[schemars(with = "u32")]
count: i32,
```

The Rust type is signed while the schema is unsigned. From 0.2.0 the field accepts a negative number, provided that the type has no other limits.